**`UserPromptExpansion`**

`UserPromptExpansion` is a TypeScript-only hook event in the Claude Agent SDK. Its callback runs when a user-typed command, or an MCP (Model Context Protocol) prompt, expands into a prompt before that prompt reaches Claude. With it, an application can block a command from direct invocation or add context when a user types a skill. The event doesn't fire when Claude invokes a skill itself.